**API rate limits and Claude Skills**

Rate limits on the Claude API can be reached when generating files with Claude Skills, a beta feature for creating documents such as Excel, PowerPoint and PDF files. The October 2025 Claude Cookbook Skills introduction, a Python notebook, suggests three responses: implement exponential backoff for retries, use batch processing for multiple files, and consider upgrading the API tier for higher limits.